**Troubleshooting: the model is missing from my platform's effort list**

*Situation.* You send `output_config.effort` in a Messages API request to control how many tokens Claude spends, and you find that your model is not among those listed for effort on your platform. Availability depends on the platform, the API and the model together, so check all three.

*You are on Amazon Bedrock and read the Managed Agents list by mistake.* Claude Fable 5.2, Claude Mythos 5.2, Claude Opus 5.6, Claude Opus 4.6, Claude Opus 4.5, Claude Sonnet 5.6 and Claude Sonnet 4.6 have effort listed there for Managed Agents but not for the Messages API. The reverse holds for Claude Mythos 5. For Messages API calls, the Amazon Bedrock choices are:

- Fable: Claude Fable 5.1, Claude Fable 5
- Mythos: Claude Mythos 5.1, Claude Mythos 5
- Opus: Claude Opus 5.5, Claude Opus 5, Claude Opus 4.8, Claude Opus 4.7
- Sonnet: Claude Sonnet 5.5, Claude Sonnet 5
- Haiku: Claude Haiku 5.5

*You are on Microsoft Foundry and checked the wrong hosting.* The Azure-hosted variant lists fewer models than the Anthropic-hosted one. Microsoft Foundry (hosted on Azure) offers effort through the Messages API only, for Claude Opus 5.5, Claude Opus 5, Claude Opus 4.8, Claude Sonnet 5.6, Claude Sonnet 5.5, Claude Sonnet 5 and Claude Haiku 5.5. Neither the Fable nor the Mythos family shows up there.

*You are using Claude Mythos Preview.* The Claude API lists effort for this model. Amazon Bedrock, Amazon Bedrock (bedrock-runtime), Claude Platform on AWS, Claude Models on Google Cloud and Microsoft Foundry all leave it off their effort lists.